**Questions and answers: participants and safety in Anthropic's clinical trial protocol skill**

These answers describe what the clinical trial protocol skill in Anthropic's life-sciences repository has Claude write into a protocol, mainly in 8.3.7 Reporting Events to Participants (30 lines) and 8.3.9 Reporting of Pregnancy (40 lines).

**How do participants report a health problem?**
They are told to report new symptoms or changes in health immediately, and a wallet card gives them a 24/7 contact number.

**When are participants told about new risks?**
Three situations prompt notice: new safety information that may affect risk/benefit or willingness to participate, a protocol amendment addressing new risks, and a Suspected Unexpected Serious Adverse Reaction (SUSAR, meaning serious, unexpected and related) at any site. The investigator provides a written summary, allows questions and documents the notification in study records.

**Does the consent form change?**
It does when new risks are identified. The amendment goes to the IRB for approval, and currently enrolled participants go through re-consent. The right to withdraw applies at all times.

**Which pregnancies are reportable?**
Pregnancies in female participants and in partners of male participants are both reported to the sponsor within 24 hours of awareness. The form records the estimated date of conception, the estimated due date and the pregnancy test result.

**How is pregnancy detected?**
Women of childbearing potential (WOCBP) have a serum β-hCG test at screening and urine tests at subsequent visits. Participants also report any missed menstrual period or suspected pregnancy immediately.

**What happens to the study intervention?**
It is discontinued as soon as pregnancy is confirmed, and no more doses are given.